The Marketplace Security Review Checklist in the Zoom plugin's Zoom Apps security guide (anthropics/knowledge-work-plugins) has ten items:

- All OWASP headers set on every response
- HTTPS enforced (no HTTP endpoints)
- PKCE (Proof Key for Code Exchange) used for OAuth flows
- State parameter validated on OAuth callbacks
- Tokens stored server-side (never in frontend)
- Token refresh implemented (tokens expire in 1 hour)
- `SameSite=None; Secure` on cookies
- CSP (Content Security Policy) allows `frame-ancestors zoom.us *.zoom.us`
- No sensitive data logged to console in production
- Environment variables for all secrets (no hardcoded credentials)